`endpoint.url_validation` is Zoom's URL validation challenge event, and the meeting dashboard example of the Zoom plugin for Claude (`anthropics/knowledge-work-plugins`) answers it at the top of `POST /webhooks/zoom`, before any signature check. The handler computes the HMAC-SHA256 hex digest of `payload.plainToken` using `ZOOM_WEBHOOK_SECRET`. Its JSON reply holds the original `plainToken` and the hash as `encryptedToken`.

```javascript
if (req.body.event === 'endpoint.url_validation') {
  const hash = crypto
    .createHmac('sha256', process.env.ZOOM_WEBHOOK_SECRET)
    .update(req.body.payload.plainToken)
    .digest('hex');
  return res.json({
    plainToken: req.body.payload.plainToken,
    encryptedToken: hash
  });
}
```